A developer maintaining greenhouse-control software needs a first-pass reviewer that lists anything suspicious. Her attempts, such as "be thorough but sensible," still produce short lists from Claude Sonnet 5, and she wants wording that asks plainly for everything.

Anthropic recommends prompt language for coverage in code review with Claude Sonnet 5, where coverage means surfacing all findings instead of pre-selecting them. It opens like this:

```text
Report every issue you find, including ones you are uncertain about or consider low-severity. Do not filter for importance or confidence at this stage - a separate verification step will do that.
```

The first sentence names the two kinds of finding to include anyway: uncertain ones and low-severity ones. The second removes filtering from this stage. That matters because Claude Sonnet 5 might apply a stated reporting bar faithfully and leave out bugs that it found but rated below it.